Dana, an accounting manager, is used to Claude pausing to ask before it changes a record in her connected ledger. She now wants a cash summary to run every week without her starting it, and she assumes the same pause will apply. That assumption is unsafe. In a tool linked through a connector, whether Claude asks for approval before an action such as changing a record depends on her permission setting. Scheduled tasks in Claude, which run a request on a schedule, have an approval mode of their own, and a new one may be set to act without asking. Once Dana creates the weekly task, her next step is to open it and check which mode it is in.